Ingrid's server has to ask the client some questions mid-request, and she also wants to attach a state string to the same reply. She is unsure whether she must choose between them.

She need not choose. In the Model Context Protocol (MCP) 2026-07-28 schema, an `InputRequiredResult` (the server's signal that more input is needed) can carry `inputRequests` and `requestState` together. The rule demands at least one of the two, and both are allowed:

```json
{
  "resultType": "input_required",
  "inputRequests": {
    "github_login": {
      "method": "elicitation/create",
      "params": {
        "message": "Please provide your GitHub username",
        "requestedSchema": {
          "type": "object",
          "properties": { "name": { "type": "string" } },
          "required": ["name"]
        }
      }
    },
    "capital_of_france": {
      "method": "sampling/createMessage",
      "params": {
        "messages": [
          { "role": "user", "content": { "type": "text", "text": "What is the capital of France?" } }
        ],
        "maxTokens": 100
      }
    }
  },
  "requestState": "eyJsb2NhdGlvbiI6Ik5ldyBZb3JrIn0"
}
```

Here one `elicitation/create` request and one `sampling/createMessage` request sit beside the state string.